Every Monday, Tomasz, who works for a managed service provider, opens one client account after another to check which machines look unhealthy. This week a client also asked which version of an application their offices are running, and he has no quick answer.

For a technician whose firm uses LogMeIn Resolve, the Resolve connector for Claude covers both chores. According to its marketplace listing, it lets IT teams see device health, alerts and inventory across every account and tenant they manage at once, instead of clicking through them one by one. The listing also says it answers hardware and software inventory questions on the spot: what is deployed, where, and on which version, across every managed device. Tomasz can put the client's version question to Claude in plain language. The connector requires a LogMeIn Resolve account and stays within his existing Resolve permissions.